**Claude Tag: "I hit API rate limits"**

"I hit API rate limits" is a Claude Tag message in Slack which means that the Claude API rate-limited the organization's traffic partway through the turn. The work isn't lost. Wait for the automatic retry, or wait a moment and mention `@Claude` in the same thread, and Claude picks up where it stopped. When the retries run out, the message reads "I hit API rate limits and stopped after retrying. Wait a moment, then mention me to continue."